**Q: When I set up the Product Counsel plugin, does it ask what kind of legal practice I work in? Where does my answer end up?**

Yes. The `cold-start-interview` skill, the setup interview of the product-legal (Product Counsel) plugin in Anthropic's GitHub repository anthropics/claude-for-legal, closes Part 0 with a question about your practice setting. There are five possible answers: solo / small firm (no hierarchy), midsize / large firm, in-house, government / legal aid / clinic, or a practice that fits none of these. The skill instructs Claude to record your answer in the practice profile, under the heading `## Who's using this`. You start the interview with this command:

```
/product-legal:cold-start-interview
```